The coordinator is the one agent in a Claude Managed Agents (beta) multiagent session that delegates work to other agents. Subagents carry out their pieces in their own threads, which are context-isolated event streams, and report back; they do not delegate further. Delegation therefore has a maximum depth of 1. A configuration that would go deeper is a validation error, raised when the agent is created or updated.